**Q: Which chart value points a self-hosted Claude Managed Agents server at its agent identity signing key on Kubernetes?**

`server.agentIdentity.secretName`, in the server chart's values file. It names a Kubernetes secret that holds the key that the server uses to sign agent tokens. Create the secret in the `cma-server` namespace first:

```bash
kubectl -n cma-server create secret generic cma-agent-identity --from-file=agent-identity/signing-key.pem
```

Then set `server.agentIdentity.secretName` to `cma-agent-identity`.

To put the change into effect on Kubernetes, follow the procedure for applying a change to the settings file. The `docker compose up -d` step belongs to the Compose stack. The same settings procedure is also the one to follow after a change to the settings or key files alone.